**Q: `issue(id: "ENG-123")` works fine for me in Linear, so I figure I can pass `"ENG-123"` as `issueId` in a mutation too. Correct?**

No. Linear GraphQL mutations always want UUIDs. The `linear-api` skill's reference in Anthropic's claude-tag-plugins repository explains that `issue(id:)` and `team(id:)` accept human-readable identifiers as a convenience, which is why `issue(id: "ENG-123")` and `team(id: "ENG")` both work. The `issueId` and `teamId` inputs do not offer that convenience.

The fix is to fetch the UUID first. For a team, for example:

```graphql
{ team(id: "ENG") { id key name } }
```

Take the returned `id` and pass it as `teamId`. Do the same for issues: look the issue up by its identifier, then use its UUID as `issueId`.